**Q: I use Claude in my browser and sometimes in the desktop app. Where's the setting for which language I talk in?**

On the web and in Claude Desktop, the language for voice mode, the feature for talking with Claude, is chosen at Settings > Capabilities > Voice > Spoken language. Anthropic also gives an alternative path, Settings > General > Voice > Language. The last item is named differently in the two paths, "Spoken language" under Capabilities and "Language" under General, but both are given for the same purpose of picking your voice mode language. These directions come from the Claude changelog entry of December 17, 2026, when voice mode in languages other than English was in beta on all plans.